The supplier-caused flag contract in Anthropic's claude-for-manufacturing plugin states that "A supplier-caused determination is a commercially significant claim." The determination says a vendor caused a defect, and it starts a search for an alternate source. Chain 5, the chain of skills that runs from a supplier-caused escape to an alternate source, therefore gates on a human owner before the flag is acted on. The approval travels inside the payload, so the consuming skill does not assume it.